**The static prompt rule in commerce-agents**

The CLAUDE.md of anthropics/commerce-agents sets a design rule for how each turn is assembled. The static prompt and `tools[]` are the same bytes on every turn. Per-request data goes in a fenced system message placed after the user's message, and history is append-only. The rule carries one condition: a model before 5.5 gets a different loop, which `docs/deployment.md` describes under "Earlier models".